# Verified, linked and shared: three states of a cloud account

Connecting an AWS account, Google Cloud project or Azure subscription in the Claude Platform Verification Portal involves three things that are easy to confuse. Verification checks the access that you granted, linking ties the account to your organization, and profile sharing passes your existing user profiles to the linked account. The portal’s statuses and messages show where an account stands on each.

Two statuses on the **Linked accounts** page come before a link exists. **Waiting for verification** is resolved by clicking **Continue verification**, and **Verification failed** by clicking **Retry verification**. At this stage the attempt lives only in the browser of the person who started it, which is why fellow admins see an account that is not linked.

Two other statuses come after the link is made. With **In progress**, Anthropic is still sharing existing user profiles with the account, and waiting is the right response. With **Taking longer than expected**, that sharing has stalled, and a status that persists is a reason to contact the account team or Anthropic support.

Verification and linking can also diverge. An Azure subscription can pass verification and still not link. The setup in Azure should then be left untouched, since access was verified. An organization whose own customers use Claude through its product should not link again, and should contact its account team.

The reverse happens when a refresh of a linked account returns “Couldn’t verify access”. Someone might have removed the access, it might be configured in a way that the portal no longer accepts, or it might never have been set up. The account remains linked in the meantime.